**Agent teams: keeping costs manageable in Claude Code**

Agent teams in Claude Code run multiple instances (teammates), each with its own context window. Three practices keep their cost under control:

- Use Sonnet for teammates, since it balances capability and cost for coordination tasks.
- Keep teams small.
- Keep spawn prompts focused. The spawn prompt is the text a teammate is started with.

Teammates load CLAUDE.md, MCP servers, and skills automatically, but everything written in the spawn prompt adds to their context from the start.